Records from only one subsidiary come back when a developer at a restaurant group runs his new activity collector. The group has four organizations under one parent organization, and he expected his claude.ai credential to cover them all.

An Enterprise Admin API key created in claude.ai works for that one organization only. A key that works across all organizations under a parent organization has two conditions: the parent organization must be enrolled in Centralized Management, and it must include a Claude Enterprise organization. When both hold, the key is created on the API keys page of admin.claude.com, under **Identity and access**.

If the group doesn't meet both conditions, the alternative is to create a key in each organization. The collector then stores four secrets and sends the matching one when it calls each subsidiary's organization.